Rafael runs IT for a small publishing house and has been asked to make AI-written code changes wait for human sign-off. He wants the steps, and he wonders whether he can then switch off the review rules already on the main branch.

Setting up Agent Approval Check, from anthropics/claude-code-action, takes two steps. He copies `examples/agent-approval-check.yml` into `.github/workflows/` in his repository, then adds `agent-approval-check` to the required status checks on the protected branch.

The existing rules should stay on, because the action is designed to run alongside GitHub's native branch protection, not replace it. On the same protected branch Rafael should also:

1. Require at least 1 approving review from someone with write access.
2. Enable **Dismiss stale pull request approvals when new commits are pushed**.